**What bounds should my validator enforce for `expiresInSeconds`?**

*I'm reading the expiry for Claude uploads from a config file and want to reject bad values before calling the Java SDK. Units and range?*

The unit is seconds, as a whole number, for example `86400L`. A Claude Files API expiry can't be shorter than 3,600 seconds (1 hour) or longer than 7,776,000 seconds (90 days), and both ends are allowed.

```java
if (seconds < 3600L || seconds > 7776000L) {
    throw new IllegalArgumentException("expiry must be 3600 to 7776000 seconds");
}
```

A value that passes goes into `.expiresInSeconds(...)` on `FileUploadParams.builder()`, where it is counted from the upload and can't be changed afterward. Setting it does not guarantee that the file is deleted. The Files API is out of beta; header-free calls need SDK 2.56.0 or later.